`GetMeetingClosedCaptionController()` is a method of `IMeetingService` in the Zoom Meeting SDK for Windows. Calling it returns an `IClosedCaptionController`, the caption controller that provides manual closed captions and live transcription. The Windows captions guide in the partner-built Zoom plugin for Claude places this call at the top of its architecture outline, between the meeting service and the controller's own methods such as `EnableCaptions(bool)`.

```
GetMeetingClosedCaptionController() → IClosedCaptionController
```